**`enable_zoom` on the `computer_20251124` tool**

`enable_zoom` is an optional boolean on the `computer_20251124` computer use tool in the Claude API's beta Messages API. It sets whether to enable an action that takes a zoomed-in screenshot of the screen. The field sits next to the tool's required fields in the definition, as in this example with illustrative display sizes:

```json
{
  "type": "computer_20251124",
  "name": "computer",
  "display_height_px": 768,
  "display_width_px": 1024,
  "enable_zoom": true
}
```